Which kinds of happenings does a solar-installer's quoting tool need to react to while its agent works? The developer has a blank Go `switch` and wants a sensible starting list.

The streaming pattern for Claude Managed Agents in the Go SDK converts each event with `AsAny()` and covers five concrete types from the `anthropic` package: agent text, tool use, an idle session, a session error and a terminated session.

```go
events:
for stream.Next() {
    current := stream.Current()
    switch event := current.AsAny().(type) {
    case anthropic.BetaManagedAgentsAgentMessageEvent:
        for _, block := range event.Content {
            fmt.Print(block.Text)
        }
    case anthropic.BetaManagedAgentsAgentToolUseEvent:
        fmt.Printf("\n[Using tool: %s]\n", event.Name)
    case anthropic.BetaManagedAgentsSessionStatusIdleEvent:
        if event.StopReason.Type != "requires_action" {
            break events
        }
    case anthropic.BetaManagedAgentsSessionErrorEvent:
        fmt.Printf("\n[Error: %s]\n", event.Error.Message)
    case anthropic.BetaManagedAgentsSessionStatusTerminatedEvent:
        break events
    }
}
```

Tool calls paused for approval are handled apart from these cases. A check of `current.EvaluatedPermission` runs ahead of the switch and sends the confirmation.